Why does the parsed result of a Claude structured outputs call carry field types in one TypeScript file and only `unknown` in another? The difference lies in where the JSON schema comes from. With the Claude TypeScript SDK's `jsonSchemaOutputFormat()`, an imported or generated schema leaves `parsed_output` as `unknown`. For TypeScript to infer the type from the schema automatically, the schema has to be declared with `as const`.

```typescript
const schema = {
  type: "object",
  properties: { email: { type: "string" } },
  required: ["email"],
  additionalProperties: false
} as const;

const format = jsonSchemaOutputFormat(schema);
```